Priya has just taken over a logistics company's automation project from a colleague who left. She knows that several agents were set up through the Claude API, but her only record is an outdated spreadsheet, and she wants to see what the API actually returns.

The Claude API's Managed Agents beta has an endpoint for this, List Agents. It is a `GET` request to `/v1/agents`, and it returns a list of agents:

```bash
curl https://api.anthropic.com/v1/agents \
    -H 'anthropic-version: 2026-10-21' \
    -H 'anthropic-beta: managed-agents-2026-04-01' \
    -H "Authorization: Bearer $ANTHROPIC_API_KEY"
```

The list is paginated, which means it arrives one page at a time. Priya reads the agents from the `data` array and checks `next_page` to learn whether more pages remain.